**`BetaManagedAgentsSearchResultCitations` and `BetaManagedAgentsSearchResultContent`**

`BetaManagedAgentsSearchResultCitations` holds the citation settings for a search result in the beta Claude Managed Agents API, and its boolean `enabled` field says whether citations are enabled for that result. `BetaManagedAgentsSearchResultContent` holds text content within a search result: a `type` of `"text"` and a `text` string whose minimum length is 1.

```
BetaManagedAgentsSearchResultCitations object
  enabled: boolean

BetaManagedAgentsSearchResultContent object
  type: "text"
  text: string   (minLength: 1)
```